**Q: I always figured that once a typed client decodes a response, whatever didn't fit the struct is thrown away. So with the Anthropic Go SDK, undocumented properties in a Claude API response are gone, correct?**

They are still reachable. The response struct, for example the `message` you get back from `client.Messages.New()`, gives you the raw JSON as a string, and reading that string is how the Go SDK exposes undocumented response properties. There are three entry points, depending on what you want:

```go
message.JSON.ExtraFields["my_field"].Raw() // a property the struct doesn't define
message.JSON.ID.Raw()                      // a property the struct defines
message.RawJSON()                          // the whole response
```

Here `my_field` is a placeholder for the name of the property you are after.